A solo developer is starting a physics study app that explains concepts, drafts practice problems and answers follow-up questions. He has no traffic data yet and needs a sensible model to begin with, along with a price for his budget sheet.

On the Claude API, Claude Opus is the default choice for most tasks. Its model ID is `claude-opus-5-6`, and it costs $4.00 per 1M input tokens and $20.00 per 1M output tokens. The cheaper models have narrower roles: `claude-sonnet-5-6` is for high-volume production workloads, and `claude-haiku-5-5` is only for simple, speed-critical tasks. A varied, early-stage study app fits neither description, so the default applies. In the Python SDK:

```python
import anthropic

client = anthropic.Anthropic()
response = client.messages.create(
    model="claude-opus-5-6",
    max_tokens=16000,
    messages=[{"role": "user", "content": "Explain quantum computing"}]
)
```